**`another plugin of that name loads first`**

Claude Code gives this refusal reason when a different enabled plugin has the same name as your mod and holds that name. The consequence is that your mod's hooks module doesn't load. The reason is written in the debug log, where it comes after `hooks module`, the mod's name, and `not loaded:`. It points to a name shared between two enabled plugins.